**Q: How much faster do campaigns launch with Gradial and Claude, and why?**

Anthropic's case study of Gradial, an AI-native platform for enterprise marketing execution, reports 90%+ faster time-to-live for campaigns. The stated cause is higher first-pass accuracy on content execution: content passes governance checks faster, which translates to higher throughput and quicker launches. The case study also gives a customer-specific figure, which is 90% faster campaign execution time for one technology customer with Gradial using Claude Opus 4.7. It describes these gains as compounding across Gradial's execution pipeline, because every downstream job benefits when Claude's output quality improves at any layer.